`requirement_cited` is the object in a nonconformance report (NCR) that identifies the requirement a part violated, under the NCR contract of the claude-for-manufacturing plugin in anthropics/claude-plugins-official. In the contract's sample NCR, built from made-up data, it has five fields that point to the exact place in a customer drawing, and it sits next to a flag set to false:

```yaml
requirement_cited:
  source: "customer drawing"
  document: "4471-B-drawing.pdf"
  locator: "p2, datum B, 4x mounting holes"
  characteristic: "true position"
  stated_value: "0.002 in max"
requirement_not_locatable: false
```